The `aws-external-anthropic:*` wildcard, when allowed on a workspace ARN in Claude Platform on AWS, does not grant account-scoped IAM actions. The ARN constraint silently filters them out. Affected actions include `CreateWorkspace`, `ListWorkspaces`, the encryption key actions, and the account-scoped telemetry destination actions. A service account that must enumerate workspaces needs a separate statement:

```json
{
  "Effect": "Allow",
  "Action": "aws-external-anthropic:ListWorkspaces",
  "Resource": "*"
}
```